# Migration note: moving a Plugins API report from Python to PHP

A nightly report lists the plugins in a Claude Enterprise organization along with their version histories. The Python job iterated over the Anthropic SDK's list results and never touched a cursor. The PHP rewrite has to do that work itself.

**What the Python SDK was doing.** For Plugins API lists, the iterators in every SDK except PHP keep requesting pages while the response's `next_page` is set. The CLI does the same unless it runs with `--format raw`. PHP and cURL callers request each page on their own.

**The loop to write in PHP.** Make the first request, read `next_page`, and send it as `page`:

```
GET /v1/organizations/plugins?limit=100
GET /v1/organizations/plugins?limit=100&page={next_page}
```

Finish when `next_page` is `null`. Counting rows is not a valid test, since List plugins may return a short page, or an empty one, with more still to come. The cursor is opaque, so copy its value as received and do not parse, modify, or construct it.

**Page sizes.** Without `limit`, a page holds up to 20 rows, and the smallest value is 1. The ceiling depends on the list:

| List | Maximum `limit` |
| --- | --- |
| Plugins, installation settings, shares | 100 |
| Versions, marketplaces | 1,000 |

Every list arrives newest first.

**Parameter names.** A slip such as sending `cursor` in place of `page` is not ignored. A query parameter that the endpoint does not recognize returns `400`, the status that also covers invalid input and operations that do not apply to the plugin or marketplace in question.